The Porkbun plugin in the Claude marketplace is the official Porkbun MCP server. It exposes version 3 of the Porkbun API as native tools for AI agents, so an assistant can call Porkbun operations directly. Its tools include `check_domain`, `list_dns_records` and `register_domain`, and the marketplace listing offers it through an "Add to Claude" link.